**Fetching one deployment run by ID in the Claude API beta**

When the ID of a specific deployment run is already known, the Claude API beta can return that run alone. The caller puts the ID in the last segment of the URL path, in place of `{deployment_run_id}`, and makes a GET request:

```
GET /v1/deployment_runs/{deployment_run_id}
```

Anthropic's beta API reference calls this operation Get Deployment Run. It is one of two endpoints on the Deployment Runs page, the other being List Deployment Runs.